Small customer requests often go missing at startups, according to Michael Segner and Jacqueline Wibowo's November 13, 2026 guide to Claude Tag for startups. Such requests are submitted in Slack and either get overlooked or reach Linear or Jira, where they are prioritized against hundreds of other tickets. The authors describe an alternative in which product, engineering and go-to-market staff discuss the idea in one Slack thread and Claude drafts a pull request reflecting all of that input, whether or not the person who raised it is technical. They call this use case "Thread to PR."